# Federation rules in the Anthropic TypeScript SDK

The Anthropic TypeScript SDK exposes organization administration under `client.organization`. Inside it, the `federation` group holds issuers and rules. A federation rule is represented by the `FederationRule` type and is managed through `client.organization.federation.rules`. In the signatures below, `{ ...params }` stands for the params object that a method accepts.

Two methods address the whole collection at /v1/organizations/federation_rules. A POST, made by `create({ ...params })`, produces a new rule and returns it as a `FederationRule`. A GET, made by `list({ ...params })`, returns a `FederationRulesPageCursor`.

Three methods address one rule by its ID, and each gives back a `FederationRule`. Reading is `retrieve(federationRuleID)`, a GET on /v1/organizations/federation_rules/{federation_rule_id}. Editing is `update(federationRuleID, { ...params })`, which sends a POST to that same path. Archiving is `archive(federationRuleID)`, a POST to /v1/organizations/federation_rules/{federation_rule_id}/archive. A delete method is not among the rule methods.

Each rule also has a set of workspaces, reached through `client.organization.federation.rules.workspaces`:

| Method | Request | Returns |
|---|---|---|
| `list(federationRuleID, { ...params })` | GET /v1/organizations/federation_rules/{federation_rule_id}/workspaces | `FederationRuleWorkspacesPageCursor` |
| `add(federationRuleID, { ...params })` | POST /v1/organizations/federation_rules/{federation_rule_id}/workspaces | `FederationRuleWorkspace` |
| `remove(workspaceID, { ...params })` | DELETE /v1/organizations/federation_rules/{federation_rule_id}/workspaces/{workspace_id} | `WorkspaceRemoveResponse` |

The last row differs from the other two. Listing and adding begin with the rule's ID, whereas removing begins with the ID of the workspace being taken off the rule.